Customer-owned storage in Enterprise Frontier Safeguards (EFS, in beta) carries no charge from Anthropic. The bucket sits in the customer's own cloud account, and the cloud provider bills the customer for its use. That bill covers storage, reads, writes, and key operations, plus any network transfer that applies.